Claude's sensitivity label blocking, a best-effort filter for files and email with chosen Microsoft Purview labels, reaches beyond the members of one Claude organization. After an Owner turns it on, it applies to everyone who uses the Microsoft 365 connector with an account from the organization's Microsoft tenant. That group includes people who are outside the Claude organization.